Halfway through building a booking site for a yoga school, a junior engineer counts the windows she has open: one for server code, one for data, one for releases, one for scheduled chores. She wants fewer places to jump between.

The Catalyst by Zoho plugin, listed in the Claude marketplace, addresses this complaint. Catalyst by Zoho is a full-stack development platform, and its listing says the plugin makes five kinds of work easier:

- creating backends
- managing databases and storage
- deploying applications
- automating tasks
- integrating with Zoho and external services

According to the listing, these become easier "without switching between multiple tools," because the plugin helps developers use Catalyst services directly from their coding workflow. The integration item names external services as well as Zoho's own. The plugin is added through the listing's "Add to Claude" link.